**Q: What's inside a single row of `data` from the Claude analytics cost endpoint?**

In the example response for the beta Get Cost By Dimension endpoint (`GET /v1/organizations/analytics/cost`), a row has four parts. The `cost` object holds the figures, the `group` object holds the row's dimension values such as `model` or `product`, and the `starting_at` and `ending_at` timestamps mark the period covered. Here is the example row with `group` trimmed to two of its keys:

```json
{
  "cost": {
    "amount": "41280.000000",
    "currency": "USD",
    "list_amount": "51600.000000",
    "requests": 128
  },
  "ending_at": "2026-10-01T00:00:00Z",
  "group": { "model": "claude-opus-5-5", "product": "chat" },
  "starting_at": "2026-09-01T00:00:00Z"
}
```

The `model` and `product` values are null unless those dimensions are in the request's `group_by[]`.